**Grouping usage by `agent_id` on Claude Platform on AWS gives me nothing but nulls. Did I break something?**

No. When you call the Usage and Cost Analytics API (beta) on Claude Platform on AWS, seven dimensions come back as `null` in every row. A dimension is a field you break results down by, reported in each row's `group` object.

Four of them are the Claude Managed Agents dimensions:

- `agent_id`
- `environment_id`
- `deployment_id`
- `session_id`

The remaining three are `user_profile_id`, `claude_tag_category`, and `claude_tag_user_id`.

Because those values are never filled in on Claude Platform on AWS, a report there can't attribute tokens or cost to a particular agent, environment, deployment, session, user profile, or Claude Tag category or user through these fields.